**Q: Surely dropping Claude Fable 5 to low effort makes it weaker than an older model running flat out?**

Anthropic's testing often found otherwise. In "Working with Claude Fable 5 in Claude Cowork," published July 16, 2026, the company reported that Claude Fable 5 at lower effort often matched or exceeded the performance of earlier models at their highest effort levels. Effort is a Claude setting: higher effort makes Claude Fable 5 plan more and check in more, and lower effort gives a faster response. The result comes from Anthropic's own testing, and the claim is "often," not always. Anthropic still advises higher effort for complex or multi-step projects.